Kwame builds data tools for an agricultural cooperative whose Claude access runs through Google Cloud (Anthropic managed). He knows the short path for reading a workspace's caps but cannot work out where his Google Cloud project fits into the address.

On Google Cloud (Anthropic managed), the List Workspace Rate Limits URL wraps the ordinary Claude API path in a Google prefix:

```
https://claude.googleapis.com/v1/projects/$ANTHROPIC_GOOGLE_CLOUD_PROJECT/locations/global/claudeOrganization/invoke/v1/organizations/workspaces/$WORKSPACE_ID/rate_limits
```

Reading left to right, the host is `claude.googleapis.com`, then comes the project from `$ANTHROPIC_GOOGLE_CLOUD_PROJECT`, then the location `global`. After `claudeOrganization/invoke` follows the Claude API path itself, `/v1/organizations/workspaces/$WORKSPACE_ID/rate_limits`. That is why `v1` shows up twice in the URL. Kwame sets the project and workspace variables, sends a `GET` with a Google Cloud access token in the `Authorization` header and `anthropic-version: 2026-10-21`, and receives the workspace's rate-limit entries.